**AgentCore Gateway targets and tool names**

A target is what you put behind an Amazon Bedrock AgentCore Gateway, such as an AWS Lambda function or your own MCP server. The gateway gives agents their MCP tools in Claude Managed Agents on Amazon Bedrock (beta), and it names each tool by joining the target name and the tool name with three underscores:

```text
<target>___<tool>
```

For example, the `search_tickets` tool on a target named `tickets` is called `tickets___search_tickets`.